Hundreds of receipts and newsletters reach Tomás's inbox each day, and his first mail script sent all of them to Claude just to find a few invitations. A cheap check in front of the model call solves that. The Claude Agent SDK email agent demo does it in its Meeting Request Extractor, a TypeScript listener (an event-driven script whose handler runs on each received email):

```typescript
const subject = email.subject.toLowerCase();
const hasMeetingKeywords =
  subject.includes("meeting") ||
  subject.includes("schedule") ||
  subject.includes("call") ||
  subject.includes("sync");

if (!hasMeetingKeywords) return;
```

The subject is lowercased first, so "Meeting" and "MEETING" both pass. Only emails that survive this test reach `context.callAgent`, the method that sends a prompt to Claude. Tomás should know the trade-off: the test reads the subject alone, so an invitation titled "Coffee on Thursday?" returns early and the model never sees it.